**Q: When I type a plain-English question into the Enterprise Search plugin, what actually happens behind the scenes? Do I just get a pile of hits from each app?**

You get one answer, produced in two steps. As the plugin's listing in the Claude marketplace describes it, Claude first decomposes your natural language question into targeted searches across every connected source, meaning each company tool you have hooked up, such as chat, email or cloud storage. Claude then synthesizes what those searches return into a single coherent answer. That answer comes with source attribution and with confidence scoring based on freshness and authority.